**Q: Adding a second MCP server to an existing MCP tunnel: new cert needed?**

No new certificate is needed, and cloudflared, Cloudflare's tunnel agent, stays unchanged too. In MCP Tunnels (private beta), the wildcard certificate already covers all subdomains of your tunnel domain. Start by adding a route to the MCP Gateway config:

```yaml
routes:
  docs: http://docs-mcp.internal:8080
  search: http://search-mcp.internal:8080
```

Apply the change with `helm upgrade` on Kubernetes or `docker compose restart mcp-gateway` on Docker Compose. Finally, register the new hostname in Claude. For the `search` route on `abcd1234.tunnel.anthropic.com`, an organization admin adds `search.abcd1234.tunnel.anthropic.com` under Organization Settings → Connectors in claude.ai.